The manager of a small bakery opens an empty folder and wants a task list and a visual board in it, without building either by hand. In Anthropic's productivity plugin (repository anthropics/knowledge-work-plugins), the `start` skill tells Claude to create whatever is missing, and both of these files go in the current working directory.

If `TASKS.md`, the markdown task list, doesn't exist, Claude creates it with the standard template found in the plugin's task-management skill. If `dashboard.html`, the visual UI, doesn't exist, Claude copies it from the plugin's own files at this path:

```
${CLAUDE_PLUGIN_ROOT}/skills/dashboard.html
```

Each action is conditional on the file being absent. Since the bakery manager's folder is empty, running `/start` there produces both files: a fresh task list from the template and a copy of the dashboard beside it.